**Q: MCP server, client requests a URI I don't have. What do I send back?**

Send a JSON-RPC error with code `-32602`, which is Invalid Params. SEP-2164, the Final Model Context Protocol proposal created on 2026-01-28, makes this a MUST for servers whenever the requested resource does not exist. The error object looks like this:

```json
{
  "code": -32602,
  "message": "Resource not found",
  "data": { "uri": "file:///nonexistent.txt" }
}
```

It has to be an error response, so a successful result with nothing in it does not qualify. SEP-2164 records the design as accepted, and the current MCP specification and changelog are authoritative if anything has changed since.